**I was reading the files of the Data Analyst plugin in Anthropic's knowledge-work-plugins repo on GitHub and keep seeing things like `~~data warehouse`. Is that a typo, or does the double tilde mean something?**

It's deliberate. The Data Analyst plugin's files use the form `~~category` as a placeholder, and it stands for whatever tool you have connected in that category. When a file says `~~data warehouse`, it is not pointing at one product. Depending on your setup, it might mean Snowflake, BigQuery, or any other warehouse that has an MCP server, the kind of server through which a tool is connected to the plugin. Read the words after the two tildes as the name of a category, and substitute the tool that you connected there.